**Q: I called the typing indicator in the Chat SDK's web adapter and nothing happened. So how does Anthropic's Managed Agents chat demo show that it's busy during a long research run?**

The web adapter has no typing indicator: `startTyping` is a no-op there. The Chat SDK × Claude Managed Agents quickstart relies on the response itself. The `useChat` hook derives its `status` from that response, and the value sits at `"streaming"` from the moment the adapter opens the stream until the turn ends. The page can therefore show a working indicator for the whole research run with no extra plumbing. The durable progress signal is separate: the agent's "on it" acknowledgment, which is a real `agent.message` event and is prompted in `setup/agent-config.ts`.